**Questions and answers on `inspection-to-capa`**

*Where does it sit in its plugin?*
It is Chain 2 of Claude for Manufacturing, published in the GitHub repository anthropics/claude-plugins-official. The chain runs `ncr-writeup` and then `root-cause-capa`, covering the quality chain end to end, from "we found a bad part" to "we fixed the reason, and we can prove it." It finishes with the 8D (an eight-discipline corrective-action report) and the redacted customer pack made from it.

*What should a person say to use it?*
Asking for the full corrective-action workflow is enough. So are the phrases "inspection to CAPA," "run the CAPA chain" and "take this nonconformance through to an 8D."

*Does the plant need connectors?*
None is required. Pasted findings and file exports will run the chain. Microsoft 365 and an ERP, either Oracle NetSuite or Infor M3, are read when they are connected.

*Will it name the root cause?*
The skill tells Claude never to give one confident verdict, because a wrong cause stated confidently ends the investigation and the fix then fails. Step 5 yields ranked causal chains instead. Each link carries evidence for and against, and each chain comes with the cheapest test that would confirm or kill it.

*What if the evidence points at a supplier?*
When the leading candidate involves purchased material, the supplier-caused flag goes up. That flag is the trigger into Chain 5, `supplier-escape-to-alternate-source`.

*What does the customer see?*
Nothing leaves until the redaction diff has been reviewed at Gate 2, after step 7. Supplier identity, cost data, other customers' names and internal process detail appear in the internal 8D and must be absent from the customer version. The removals are shown as a reviewable diff, never applied silently. A recurrence remains in the pack, since deleting it would be misrepresentation, not redaction.